Claude Managed Agents is not eligible for zero data retention (ZDR), and this status also covers its webhooks feature, which is in beta and notifies an endpoint of major state changes. One exception exists: self-hosted Managed Agents under Legacy ZDR. Outside that case the ZDR status is "Not eligible". Managed Agents sessions are stateful resources whose transcripts persist until the developer deletes them.